Hours-long agent sessions, multistep deep research, and analysis that ends in a completed deck, spreadsheet, or document all call for hard reasoning and long-horizon agentic work. Anthropic released a model built for these jobs on November 9, 2026. It will not be retired before November 9, 2027, and it carries the status Active (latest). That model is Claude Fable 5.2.